Olu, a developer at a film production company, is wiring up an OAuth sign-in for an MCP connection that must renew itself. His editor offers three similarly named types, and he cannot tell which fits creating, reading back or changing the renewal setup.

Managed Agents vault credentials in the beta Claude API use one MCP OAuth refresh type per stage:

- `BetaManagedAgentsMCPOAuthRefreshParams` carries the OAuth refresh token parameters for creating a credential with refresh support.
- `BetaManagedAgentsMCPOAuthRefreshResponse` is the OAuth refresh token configuration returned in credential responses.
- `BetaManagedAgentsMCPOAuthRefreshUpdateParams` holds the parameters for updating the OAuth refresh token configuration.

Olu picks the `Params` type when he first creates the credential, reads the `Response` type from what the API returns, and uses the `UpdateParams` type when the refresh configuration later needs to change.